`onSmartSummaryEnableActionCallback` drives the confirmation dialog for enabling Smart Summary, Zoom's AI-generated meeting summary feature, in the Zoom Meeting SDK for Windows. The callback passes an `IMeetingEnableSmartSummaryActionHandler*`. The app reads `GetTipTitle()` and `GetTipString()`, shows the tip in its UI, and then calls `Confirm()` or `Cancel()`. The Zoom plugin in Anthropic's knowledge-work-plugins repository gives this version:

```cpp
void onSmartSummaryEnableActionCallback(
    IMeetingEnableSmartSummaryActionHandler* handler) override 
{
    if (handler) {
        const zchar_t* title = handler->GetTipTitle();
        const zchar_t* tip = handler->GetTipString();
        // Show UI with tip, then:
        handler->Confirm();  // or handler->Cancel();
    }
}
```